`anthropic-beta: managed-agents-2026-04-01` is the beta header that example requests send to the Claude API's Delete Session Resource endpoint, which deletes a resource from a Managed Agents session. It appears alongside the version header `anthropic-version: 2026-10-21`. In curl, the pair is written as:

```bash
-H 'anthropic-version: 2026-10-21' \
-H 'anthropic-beta: managed-agents-2026-04-01'
```

The same two values are used in the examples for `api.anthropic.com`, Claude Platform on AWS and Google Cloud (Anthropic managed).